**Q: Our CI uses Workload Identity Federation with `ant`, and the federation rule requires a workspace ID. I exported `ANTHROPIC_WORKSPACE_ID`. Isn't that enough?**

Not with the `ant` CLI. Workload Identity Federation is the way for non-interactive workloads such as CI, servers and containers to authenticate to the Claude API. Without a profile, `ant` doesn't pass `ANTHROPIC_WORKSPACE_ID` into the exchange.

Put `workspace_id` in a federation profile, and set `ANTHROPIC_PROFILE` to that profile's name. With an existing federation profile called `ci`:

```sh
ant profile set workspace_id wrkspc_01... --profile ci
ANTHROPIC_PROFILE=ci ant models list
```

`ant profile set` only edits a profile's config and never creates one, so the federation profile must exist beforehand.